Suppose a coding chat on the Claude Messages API should be summarized at 100,000 input tokens. That value is allowed, as it sits above the 50,000 minimum, and it starts summarizing earlier than the 150,000 default would. The feature is threshold compaction, a beta that is off until the request opts in by sending the `compact-2026-01-12` header and listing a `compact_20260112` edit under `context_management.edits`. In the Python SDK:

```python
client = anthropic.Anthropic()

response = client.beta.messages.create(
    betas=["compact-2026-01-12"],
    model="claude-opus-5-6",
    max_tokens=16000,
    messages=[{"role": "user", "content": "Help me build a Python web scraper"}],
    context_management={
        "edits": [
            {
                "type": "compact_20260112",
                "trigger": {"type": "input_tokens", "value": 100000},
            }
        ]
    },
)
```